**Handing a batch from a submitter job to a watcher job**

One nightly job creates a batch with Claude's Message Batches API, and a separate job checks on it later. The second job has to know which batch to ask about. The simplest handoff is to save the identifier from the creation response, a string like `msgbatch_01HkcTjaV5uDC8jWR4ZsDV8d`. If it was never saved, the watcher can list batches instead, since the list endpoint returns every Message Batch in the Workspace. Either route yields the batch's `id`, the value that polling needs.